**Q: Doc sync workflow in Claude Code Action: which permissions, checkout settings and tools let Claude commit?**

The Documentation Sync on API Changes example in the Claude Code Action solutions guide uses write permissions for the doc updates and checks out the pull request's branch:

```yaml
permissions:
  contents: write
  pull-requests: write
  id-token: write
steps:
  - uses: actions/checkout@v6
    with:
      ref: ${{ github.event.pull_request.head.ref }}
      fetch-depth: 0
```

Tools are allowed through the `claude_args` input of the `anthropics/claude-code-action@v1` step:

```yaml
claude_args: |
  --allowedTools "Read,Write,Edit,Bash(git:*)"
```

`Read`, `Write` and `Edit` cover file operations, while `Bash(git:*)` covers the Git operations used for committing. With all of these in place, Claude can commit documentation updates to the branch, as the example's prompt asks it to do.